**T6: `argv[1]` path handling, before and after refinement**

T6 covers how the `canary` demo CLI opens `argv[1]` with no canonicalization or allow-list. In the Claude Cookbook recipe "The vulnerability detection agent" (April 22, 2026; Python Claude Agent SDK; claude-opus-4-7), the agent's initial threat model gave T6 an unknown likelihood that depended on the invoker's privilege. The refined model, written after the owner's answers, rated it low impact and low likelihood. The caller is already the user, so path tricks cross no privilege boundary.